**Watching a dream as it works**

To see what a dream is reading and writing, stream the events of the session that executes it. Dreams are beta Claude API jobs that reorganize a memory store from past session transcripts, and each is carried out by a session with a `sesn_...` ID. Before that session begins there is no ID to stream from, and the dream object shows `null`. The field to read for this ID is `session_id`.

```json
"session_id": null
```